A local connector is a kind of connector that a Claude plugin can include. It runs a program on a machine, such as the user's own computer or one in the cloud, rather than reaching a service over the internet. That makes it one of the plugin parts that run code. On the plugin's page in claude.ai or the Claude desktop app, it is either marked Runs in each session or listed apart from the plugin's other connectors.